**Setup for my first grant is finished. Which events should I look for when I try it out?**

Run two sessions, in this order, before agents rely on the workload authorization grant (the beta feature of self-hosted Claude Managed Agents that gets each agent an OAuth token for an MCP server).

First, start a session with only the vault that holds the `wag` credential and ask for an MCP tool. If the tool call waits for confirmation, confirm it. The session's events must include `agent.mcp_tool_result` with the tool's answer.

Second, do the same with no vault. This time a `session.error` event must show `no credential is stored` for that MCP server's entry.

These are only the opening tests. Refusal tests for an unknown agent and a forbidden scope come next.